# Pre-flight checklist: sharing a Claude Tag channel with another company

Claude Tag is Claude working in Slack channels with its own tool accounts. A Slack Connect channel is one your workspace shares with another company. Run these checks before you turn Claude Tag on in such a channel, or before you share a channel where it is already on.

1. **Confirm the guest setting.** Claude Tag answers in Slack Connect channels when How should Claude work in channels with guests is Channel only or Full access.
2. **Expect reduced abilities.** With either value, it works there without memory, skills, repositories or workspace search. Workspace and organization settings aren't inherited, with one exception: a bundle attached specifically for Slack Connect channels.
3. **Review the bundles.** Access bundles are what give Claude Tag credentials. Read the list on the channel's page and take the channel out of any bundle that shouldn't be used there.
4. **Reread the instructions.** Assume the other company has access to the channel's instructions and to everything Claude Tag can use in the channel.
5. **Know who can ask.** The other company's people can read the replies. They can also request help that uses Claude Tag's connectors there, unless you are on an Enterprise plan with Who can tag Claude set to Only roles with Claude Tag access.
6. **Consider Slack guests in the same scope.** Setting either value also lifts the rule that keeps Claude Tag off in channels containing a guest, and guests can read what it posts. Under Channel only, count the channel's instructions and those of directly attached bundles as visible to them. Under Full access, add everything the scope inherits.